Predict-before-measure is a requirement on each round's proposal in a Claude cost-reduction search. For every cell, meaning each configuration to be tested, the optimizer gives a point estimate and an 80% interval, on both score and cost. The proposal also lists named falsifiers of the form "if X happens, the lever is dead; say so". After the round, outcomes are compared to the intervals, and misses cause the next round's intervals to be shifted and widened.